Farm co-ops use an advisory tool that weighs soil data and weather into planting plans, and it also sends plain weekly digests. Finance wants lower spending, while agronomists want the strongest possible plans. The tool runs on Claude Opus 4.7, with Claude Opus 4.8 under evaluation.

Effort, set in `output_config.effort` on a Messages API request, lets each job get its own level of token spending. On Claude Opus 4.7, `high` is the minimum for most intelligence-sensitive workloads, which covers the planting plans. Cost-sensitive workloads like the digests can use `medium`. `max` is justified only when evals show measurable headroom at `xhigh`.

The same guidance applies to Claude Opus 4.8. On that model, a step down to `medium` or `low` should come only after the team has measured that the lower level holds quality on its evals.